**I ran `eval` on `ant auth print-credentials --env`, but my Python script still sees no token. What did I miss?**

The variables were set in your shell but never exported. The Anthropic CLI's `--env` output consists of bare `KEY=value` lines without `export`, so a child process such as `python` doesn't inherit them. Wrap the `eval` in `set -a`, which auto-exports assignments, and turn it off again with `set +a`:

```sh
set -a; eval "$(ant auth print-credentials --env)"; set +a
python my_script.py
```

The output sets `ANTHROPIC_AUTH_TOKEN`, and also `ANTHROPIC_BASE_URL` if the profile has a base URL. Once exported, the Anthropic SDK in `my_script.py` picks up `ANTHROPIC_AUTH_TOKEN` from the environment, so the script runs with the credential from your `ant` profile.